The owner of a furniture outlet, Mr. Okafor, is happy for an assistant to propose price changes, but he wants a person to sign off first. He asks his developer who actually enforces that sign-off and which code touches the store.

A merchant agent built with `/scaffold-commerce-agent`, from Anthropic's commerce-builder plugin, treats each write as a staged change that the host application applies. Its config carries two settings from the interview, `require_host_approval` and `approval_surface`. The decision record, kept in the project's `CLAUDE.md`, states who enforces approval, so the answer to his first question is written down.

With host approval, host code sets the approval mark, as `change_action` does in the anthropics/commerce-agents reference; the commerce-merchant-operations skill covers this. The platform write itself is performed by `apply_change` in the backend either way, with or without host approval.